Three people at one client company send prompts through your app, and your team also calls the Claude API for its own usage. How many records does Anthropic need to attribute this traffic? One. The company is the end customer, so requests for all three people go out with the same ID, and your own usage doesn't need a record. Adding a fourth person at the company doesn't change the count, because Claude Platform's rule is a single user profile per end customer.